Confirming misuse changes two values in the file that answers a Safety Case, the possible-misuse report of Enterprise Frontier Safeguards (EFS) on Amazon Bedrock. One is the finding, and the other is the list of categories. For the list, the reviewer copies from the Case the categories they confirmed, stopping at four, and uses `other` if none fits. Those entries go in `policy_categories`, and the finding is written by setting `determination` to `violation`.